An automation engineer has built a slide table with a Python library, but one formatting detail on the cells can't be set through the library's calls. She asks whether it is acceptable to edit the underlying markup for that one change.

According to the PowerPoint XML Reference in the Pitch Agent's pitch-deck skill (repository anthropics/financial-services), it is. The reference allows direct XML editing only in three cases:

- Modifying properties of existing elements that python-pptx doesn't expose
- Fine-tuning cell formatting after table creation via python-pptx
- Adjusting specific shape properties not available via the python-pptx API

Her change is the second case, since the table already exists and was created with python-pptx, the Python library for PowerPoint files. Each of the three cases concerns an element that is already on the slide. The reference also says to make such edits on a backup copy, never on the original file.